After tagging an old Azure key, the developer of a farm-equipment parts finder marks the whole Azure checklist as done and moves on to Claude. That is premature. With customer-managed encryption keys (CMEK) on Claude Platform or Claude Enterprise, adding `anthropic-org-<ORGANIZATION_UUID>=true` to an existing Azure Key Vault key stands in for creating a key and for nothing else. Two steps remain.

He creates Anthropic's service principal in his Entra tenant and copies the `id` from the output:

```bash
az ad sp create --id 8635ae1a-3e5d-44e8-a4ed-e0f614466f87
```

If it already exists, `az ad sp show --id 8635ae1a-3e5d-44e8-a4ed-e0f614466f87 --query id -o tsv` returns the same `id`. He then assigns that principal the **Key Vault Crypto Service Encryption User** role on the key itself, through the key's **Access control (IAM)** tab or `az role assignment create`.